A reviewer at a language school is reading a pull request for a Ruby homework-feedback tool. Five files each build a Claude client with the secret written inline, and a sixth receives a particular department's secret as a method argument. Which of these should stay?

Only the sixth has a reason to. In the Anthropic Ruby SDK, the explicit form exists for the case where one specific key must be injected:

```ruby
client = Anthropic::Client.new(api_key: "your-api-key")
```

In the sixth file, the method's argument takes the place of that placeholder string. The other five files are hardcoding a key, which should be avoided. They switch to the default form, `Anthropic::Client.new` with no arguments, which finds Claude API credentials in the environment: `ANTHROPIC_API_KEY`, `ANTHROPIC_AUTH_TOKEN`, or an `ant auth login` profile.